**Executable content in MCP icons**

An icon payload in the Model Context Protocol (MCP) MAY contain executable content, for example an SVG with embedded JavaScript or extended capabilities. The 2026-07-28 specification therefore requires consumers to exercise caution when fetching and rendering icons. Consumers MAY choose to disallow specific file types or otherwise sanitize icon files before rendering them.